A late-result message in async tools on the Claude Messages API is a `user` message that delivers `tool_result` blocks for calls answered earlier as `"running"`. When Claude has ended its turn, the application sends such a message to continue the conversation. Although its role is `user`, it carries tool output, and it must not be counted as the user's approval of a risky tool call. If Claude's last response asked the user to confirm an action, the late results do not supply that confirmation.